**If the attack surface audit stumbles on a real-looking vulnerability, disclosure is left to me, correct?**

Correct. The Default Attack Surface Reduction stage of the attack-surface-analysis skill, part of Anthropic's Claude Security plugin for Claude Code, is not a bug-hunting stage, but vulnerabilities can turn up as a byproduct. When a likely vulnerability appears mid-audit, the skill gives Claude three instructions: flag it immediately, treat the details as sensitive, and leave all reporting to the user. Coordinated disclosure is named explicitly as part of the reporting that stays with you, so it is not something Claude is meant to start.